Rereading every Claude Academy course record on each run is avoidable if the first listing ends at the most recent change. A later run then starts from the final enrollment you saw and reads just the changes. To get that sequence from the Admin API in Python, sort ascending by `updated_at`:

```python
client.organization.academy.enrollments.list(
    order_by="updated_at", order="asc", limit=1000
)
```

An enrollment is one member's record in one course; Claude Enterprise organizations can list them unless HIPAA readiness is enabled.